A support technician covers a mixed fleet of Macs, Windows PCs, and Linux workstations. A user describes a failure in Claude Desktop that matches no known error message, and the technician wants to see what the app recorded.

Claude Desktop connected to Claude for Government writes a log named `main.log`, and its location depends on the operating system:

| Platform | Path |
| - | - |
| macOS | `~/Library/Logs/Claude-3p/main.log` |
| Windows | `%LOCALAPPDATA%\Claude-3p\logs\main.log` |
| Linux | `~/.config/Claude-3p/logs/main.log` |

Linux has one exception. Until the app is configured, the log is at `~/.config/Claude/logs/main.log`, without the `-3p` suffix. If this user's Linux workstation hasn't been configured yet, the technician looks there. On macOS the file sits directly in the `Claude-3p` folder, while Windows and Linux place it in a `logs` subfolder.